`ReadJsonDocumentAsync` is an `HttpClient` extension method that the C# Model Context Protocol (MCP) quickstart weather server defines to simplify JSON request handling. Given a `requestUri`, it calls `client.GetAsync(requestUri)`, then `response.EnsureSuccessStatusCode()`, and returns a `JsonDocument` parsed from the response content stream. It is written by the developer in an extension class named `HttpClientExt`.

```csharp
using System.Text.Json;

internal static class HttpClientExt
{
    public static async Task<JsonDocument> ReadJsonDocumentAsync(this HttpClient client, string requestUri)
    {
        using var response = await client.GetAsync(requestUri);
        response.EnsureSuccessStatusCode();
        return await JsonDocument.ParseAsync(await response.Content.ReadAsStreamAsync());
    }
}
```